**`app.registerTool` with zod: the code pattern**

`app.registerTool` in the MCP Apps SDK takes a tool name, a definition with `title`, `description` and `inputSchema`, and an async function that runs the call. This TypeScript view script registers `add_item`, an app tool that Claude can call to change the open MCP App. It needs `@modelcontextprotocol/ext-apps` 1.7.0 or later, zod 4.2 or later, a bundler, and `<ul id="items"></ul>` in the view's HTML.

```ts
import { App } from "@modelcontextprotocol/ext-apps";
import { z } from "zod";

const app = new App({ name: "Shopping list", version: "1.0.0" });

app.registerTool(
  "add_item",
  {
    title: "Add item",
    description: "Add an item to the shopping list that is open in this view.",
    inputSchema: z.object({ name: z.string().describe("The item to add") })
  },
  async ({ name }) => {
    const item = document.createElement("li");
    item.textContent = name;
    document.querySelector("#items")?.append(item);
    return { content: [{ type: "text", text: "Added " + name + "." }] };
  }
);

await app.connect();
```